**I assumed the SAP MDK MCP Server plugin for Claude only scaffolds brand-new projects. Is that right, or does it help later on too?**

That is too narrow. Creating an app is one of four activities that the plugin's Claude marketplace listing names. In the listing's words, the SAP MDK MCP Server is for this: "Create, validate, migrate, and deploy cross-platform mobile apps." The apps in question are those built with the SAP Mobile Development Kit, abbreviated MDK. So, by the listing's account, the plugin's AI-assisted development covers validation, migration and deployment as well as the initial creation of an app, and the apps it targets are cross-platform mobile ones.